A screenwriting tool keeps a full script and a long notes thread in the prompt cache. When a writer clicks "deep rewrite," the app asks Claude Fable 5.2 to think harder by changing the request's top-level `effort`. The developer finds that the cached history isn't always reused afterward.

That is a known side effect: a new top-level `effort` value on the next request can invalidate the cached messages. The alternative is per-message effort, which changes the level within a conversation and keeps the prompt cache. It is in beta, is available only on certain platforms, and uses this header value:

```text
mid-conversation-output-config-2026-07-01
```

A per-message change holds until another one replaces it, so the app should lower effort again after the rewrite. Where per-message effort isn't available, the top-level value remains the fallback, with the possible loss of cached messages.